**Four steps from current roadmap to follow-up**

Four steps carry a roadmap change from start to finish in Anthropic's Product Management plugin. Understanding the current state comes first. Determining the operation, meaning which kind of change the user wants, comes second. Generating a roadmap summary is third, and following up closes the sequence. This ordering is the workflow that the roadmap-update skill, invoked as `/roadmap-update`, gives Claude.